MCP server images are a channel for indirect prompt injection, meaning that steering text comes in through tool output instead of from the user. With the MCP connector (beta) of the Claude Messages API and the `mcp-client-2026-11-21` header, an image from a Model Context Protocol (MCP) server is handed to Claude before the application can examine it. Words inside that image may be meant to steer Claude. The precaution is to connect only trusted servers.